**Both Opus and Sonnet are numbered 5.6, so can I file a single task with one doc link for upgrading our two services? One goes to each model.**

You will need two links. The shared version number does not mean a shared guide: the Claude Platform documentation handles Claude Opus 5.6 in the "Claude Opus 5.6 migration guide" and Claude Sonnet 5.6 in the "Claude Sonnet 5.6 migration guide". Attach the Opus guide to the service that is moving to Claude Opus 5.6, and the Sonnet guide to the service that is moving to Claude Sonnet 5.6. Whether you track the work as one task or two is up to your team, but each service should point to the guide named for its own target model.